**Q: Is there any planning to do ahead of Claude SSO setup, or can I go straight to verifying our domain?**

Do some preparation first. Before configuring single sign-on for a Claude Team plan, Enterprise plan or Claude Console organization, you should understand how parent organizations work, work out which setup path applies to you, and finish any prerequisite steps, such as merging organizations. Anthropic's Help Center guide "Important considerations before enabling single sign-on (SSO) and JIT/SCIM provisioning" covers these three topics. After that, confirm your role (Owner or Primary Owner on Team and Enterprise, Admin on Console) and move on to domain verification.